In the Model Context Protocol (MCP) Specification Enhancement Proposal (SEP) process, `draft` and `in-review` are the two review statuses, and the sponsor sets both. The sponsor is the person who acts for the group backing the proposal. `draft` means that the SEP has a sponsor, that its pull request is ready for review, and that informal review is happening in PR comments. `in-review` means that the SEP has moved to formal review: it sits in the SEP review queue or on the Core Maintainer agenda.